**Briefing: the shape of `agent_toolset_20260401` in the Anthropic Terraform provider**

*Subject.* The `anthropic_beta_agent` data source in `anthropics/terraform-provider-anthropic` retrieves a Claude Managed Agents agent. This briefing covers the read-only block `tools.agent_toolset_20260401` and where its branches end.

*Two attributes of different types.* The block exposes `configs` and `default_config`. The former is an Attributes List with nested attributes for individual tools. The latter has the type Attributes, and it is the resolved default configuration for agent tools. Someone looking for the entry of a named tool such as `bash` reads `configs`, and someone looking for the resolved defaults reads `default_config`.

*Policy options.* Within `configs`, the tools `bash`, `edit` and `glob` each have a `permission_policy`, which is the permission policy for tool execution. An example path is `tools.agent_toolset_20260401.configs.bash.permission_policy`. Three nested options appear beneath it, and their names are `always_allow`, `always_ask` and `auto`. All three have the type Attributes and are read-only.

*Where the schema stops.* For `bash` and `edit`, none of the three options lists any attribute. A path such as `tools.agent_toolset_20260401.configs.bash.permission_policy.auto` has its own nested schema, but that schema is empty. The same applies to `always_allow` and `always_ask` on both tools.

*Status.* The provider is beta pre-release software, and Anthropic notes that continued development may bring breaking changes that require configuration updates.